**Forum thread: new server pod won't start after switching to an InvokeModel gateway**

**Question.** We run self-hosted Claude Managed Agents on Kubernetes. Our model gateway, the service we operate to receive the server's model calls, accepts Amazon Bedrock's InvokeModel format. I applied these settings with `helm upgrade`, and the new server pod doesn't start.

```yaml
inference:
  provider: gateway
  gateway:
    url: "https://llm-gateway.example.com/v1/model/{model}/invoke"
    format: bedrock-invoke
    model_map:
      claude-opus-5-6: "us.anthropic.claude-opus-5-6"
      claude-sonnet-5: "us.anthropic.claude-sonnet-5"
  credentials:
    supplier: env
    env: { var: LLM_GATEWAY_KEY }
    send_as: { header: x-api-key }
```

**Answer.** Your URL meets the `bedrock-invoke` rules: it uses `https://`, it ends in `/invoke`, and `{model}` shows where the model ID goes. Look at the `cma-server-upstream` Secret. A new server pod doesn't start while that Secret lacks the gateway key, which is why the key goes in ahead of `helm install` or `helm upgrade`. If your server values file sets `earlierNames: true`, the Secret has another name.

Store the key under the name that `env` gives, here `LLM_GATEWAY_KEY`. The server chart then passes that variable to the servers. This differs from the Docker Compose stack, where you pass the variable to the server yourself.

**Follow-up.** Can I rename the variable?

**Answer.** Yes, with capital letters, digits, and underscores. The chart refuses a name that it or the server uses for another purpose, and `HTTPS_PROXY` is one such name.

Also check whether your gateway inserts `cache_control` breakpoints. Under the `gateway` provider it may add at most one, and under the default provider it may add none. Beyond that, some turns can fail.